**Q: `${CLAUDE_PROJECT_DIR}` is always my main checkout, right? Even with `--worktree` or after `/cd`?**

Not always. In Claude Code hooks, `${CLAUDE_PROJECT_DIR}` means the directory the session started in. When you launch with the `--worktree` flag, the session starts in the worktree, so the placeholder points at the worktree rather than your main checkout.

The `/cd` command adds one more exception. On Claude Code v2.1.345 or later, once you run `/cd`, command hooks that are defined only in the new directory's settings receive that new directory as `${CLAUDE_PROJECT_DIR}`.

Keep this separate from the case where Claude enters a worktree partway through a session. There the placeholder doesn't move and still refers to the directory where the session began.